To route all model traffic through one internal proxy, a weather-data company gives its developers a shell profile that points Claude Code at a custom `ANTHROPIC_BASE_URL`. The company uses its own encryption key on Claude Platform, and the profile's maintainer wants nothing from the coding tool's operational reporting left outside that key.

When Claude Code connects through an LLM gateway or proxy in this way, customer-managed encryption keys (CMEK) don't apply to its operational telemetry. The available control is to turn the telemetry off by setting the `DISABLE_TELEMETRY` environment variable to `1`:

```bash
export DISABLE_TELEMETRY=1
```

Adding that line to the same profile that sets `ANTHROPIC_BASE_URL` means every developer who gets the proxy setting also gets the telemetry turned off.